**Q: I'm updating our list of container images before we leave the research preview MCP tunnel (Helm chart 2) in Claude Enterprise. I figure it's one image out, one image in. Correct?**

No, the current release adds an image. Chart 2 has a proxy image, `mcp-proxy`, and no tunnel client image. The current release ships two images:

- `tunnel-gateway`, the proxy
- `tunnel-client`, the tunnel client, which has no counterpart image in chart 2

List both. Anthropic's release workflow signs the two images and the Helm chart, which gives you three digests to take from the MCP tunnel releases page. Check the signatures before each install or upgrade, since Helm, Argo CD and Docker won't do it. A chart 2 tunnel can't be upgraded in place, so these images go into a new install next to the old one.